Priya maintains a payments service and wants pull requests rated so that a rule can say "medium risk or lower". Her teammate wants only a yes-or-no answer about breaking changes. A custom classifier in Claude Approvals (public beta, Team and Enterprise plans) can give both. A classifier is a question about a pull request that a Claude model answers, and `outputs` in its `def.yml` lists the possible answers. Each output needs a `type`.

```yaml
outputs:
  risk: { type: ordinal, values: [low, medium, high] }
  breaking: { type: criteria, values: ["yes", "no"] }
  effort: { type: numeric, min: 1, max: 5 }
```

An `ordinal` output lists its `values` least first and supports all six operators, so Priya's rule can use `<=`. A `criteria` output takes a list of words and supports only `=` and `!=`. A `numeric` output needs whole-number `min` and `max` and supports all six operators.